# Incident timeline: the ticketing key that arrived as a placeholder

This illustrative timeline follows a Claude Managed Agents session calling a hypothetical ticketing API that reads its key from a JSON body field. The key was stored in a vault as an `environment_variable` credential, meaning that sandbox code sees an opaque placeholder and the real key is swapped in at egress. Such credentials need Anthropic-managed egress and do not work with self-hosted sandboxes.

**Monday.** A developer creates a test credential through the API and leaves out `injection_location`, the setting that selects which request parts (header, body) receive the secret. With the field omitted entirely, the API enables both. Calls succeed.

**Wednesday.** An operator adds the production key through the Console and keeps the defaults. Console-created credentials are header-only by default.

**Thursday, 09:10.** Every call fails with the ticketing service's own authentication error. The key is valid and the host is allowed.

**09:40.** The team finds the cause. Body injection is off, and a placeholder in a disabled location is neither substituted nor stripped. The service has been receiving the literal placeholder string in its key field and rejecting it.

**09:55.** Two fixes are available: tick body injection in the Console form, or `POST` the credential with this payload. The team chooses the second:

```json
{"injection_location": {"body": true}}
```

**09:56.** The session is left running. An update to `injection_location` takes effect on a running session's next operation, and the next call authenticates.

**Follow-up.** The team's runbook now records, for each service, where it reads its key, and notes that the API and the Console start from different defaults.